The social-content-engine skill in Anthropic's small-business plugin tells Claude never to restate a Shopify price from memory. For every post that names a number, Claude reads this field fresh:

```
variants[].price
```

Its gotchas file gives two reasons: prices change between sessions, and a wrong price in a public post cannot be quietly fixed after people have seen it. If the Shopify connector returns no price, Claude is to say that the price is unavailable and ask the owner.